Reviewing pull requests is most of Arjun's week, and he creates a fresh GitHub codespace for nearly every one. Signing in to Claude Code by hand in each new codespace has become the slowest part of his routine.

A Codespaces secret carries Claude Code authentication from one codespace to the next. Arjun has two choices for what to store. One is `ANTHROPIC_API_KEY`. The other is `CLAUDE_CODE_OAUTH_TOKEN`, which he generates by running:

```bash
claude setup-token
```

He saves the value as a Codespaces secret under the matching variable name. GitHub Codespaces automatically exposes secrets as environment variables inside the container, so the credential is present in each codespace he opens and he does not have to wire it into the container himself.